A chat backend in C# may run many conversations through one client, and refusal fallback state is kept per conversation. The Anthropic C# SDK creates that state with `BetaFallbackState.Create()` and scopes it with a `using` block:

```csharp
var fallbackState = BetaFallbackState.Create();
using (fallbackState.Use()) { /* this conversation's calls */ }
```

The fallback model itself is named on the client:

```csharp
new AnthropicClient { Handlers = [new BetaRefusalFallbackHandler { Fallbacks = [new("claude-opus-4-8")] }] }
```

That is `BetaRefusalFallbackHandler` from `Anthropic.Helpers`, intended for platforms where server-side fallbacks are not documented. It is unavailable when the model is `claude-sonnet-5-5` and the request carries `between_tools`.